**Q: Where do I sign up for the feature that logs when Anthropic staff view our Claude API data?**

The feature is called Access Transparency, and you request it by contacting your Anthropic account representative. The same person is who you ask to find out whether your organization already has it enabled. Access Transparency is available to eligible customers, and eligibility is something your contract terms or your representative can confirm. Once it is enabled, each human view of your covered content by an Anthropic employee writes an `anthropic_access` activity to your Compliance API Activity Feed. Be aware that you can't turn it off in the Claude Console or through the API.